**When commercial data may be handled where Anthropic operates**

Responding to an incident, supporting a product or conducting a safety-related review can involve processing customer data from Claude Enterprise, the Anthropic API or another Anthropic commercial product. Such work may take place in countries where Anthropic or its affiliates operate. Anthropic refers to these activities as internal processes, and the three named here are examples of them. The storage location for the data is the US.